Nadia builds a support agent for a furniture retailer and runs it through Amazon Bedrock. A teammate left her a note with the ID of the place where the agent keeps what it remembers, and she wants to look up its name and description before she touches anything.

What she holds is the ID of a Claude Managed Agents memory store, a named container for agent memories. On Amazon Bedrock, the beta endpoint Retrieve a Memory Store looks one up by that ID:

```
GET /anthropic/v1/memory_stores/{memory_store_id}
```

The method is `GET`, the path begins with `/anthropic/v1`, and her ID replaces `{memory_store_id}`. A successful call responds with status 200 and a `BetaManagedAgentsBedrockMemoryStore` object, which in the documented example includes `name` and `description` among its fields.